**Reviewing a teammate's pull request: they used Anthropic's example for running an SDK worker inside the sandbox, unmodified, for our self-hosted Claude Managed Agents server. Approve?**

Request changes. Those samples read the environment key, `ANTHROPIC_ENVIRONMENT_KEY`, so they don't work as written for production on a self-hosted server. A session's container must not receive that key there, since the server accepts it for every session in the environment and the container needs only one.

The adapted worker should rely on the work item's secret, which is valid for a single session and is stored in a file that `ANTHROPIC_WORK_SECRET_FILE` names. While you're in the review, confirm that the worker is built on the latest SDK version and that `ANTHROPIC_BASE_URL` is an address the container can reach.